**Recording a preference for later sessions**

A user tells your application once that release notes should be written as bullet points, and future Claude Managed Agents sessions should know it. Writing that sentence into a memory store (beta), the persistent storage that agents carry across sessions, takes a location and some text. With `store` as the memory store, the Python SDK code is:

```python
mem = client.beta.memory_stores.memories.create(
    store.id,
    path="/preferences/release_notes.md",
    content="Write release notes as bullet points.",
)
```

Should the preference change, call `update()` on the memory instead, since `create()` never replaces what is already stored.